Some Ruby programs need to handle Claude API list results page by page, deciding for themselves when to fetch the following page. The Anthropic Ruby SDK supports this with a manual loop: process the items in `page.data`, stop if nothing follows, and otherwise replace `page` with its successor. The check is `#next_page?` and the fetch is `#next_page`. This example prints message batch IDs:

```ruby
anthropic = Anthropic::Client.new
page = anthropic.messages.batches.list(limit: 20)
loop do
  page.data&.each { |batch| puts(batch.id) }
  break unless page.next_page?
  page = page.next_page
end
```